**Q: Which environment variables does a per-session Managed Agents sandbox container need from my dispatcher?**

Inject five. In a Claude Managed Agents self-hosted environment, four come from the `work` item that the work poller yields, and one is passed through from the orchestrator:

| Variable | Value |
|---|---|
| `ANTHROPIC_SESSION_ID` | `work.data.id` |
| `ANTHROPIC_WORK_ID` | `work.id` |
| `ANTHROPIC_ENVIRONMENT_ID` | `work.environment_id` |
| `ANTHROPIC_WORK_SECRET` | `work.secret` |
| `ANTHROPIC_BASE_URL` | passed through |

Watch the two IDs that look alike: the session ID sits under `work.data.id`, while the top-level `work.id` identifies the work item. `ANTHROPIC_ENVIRONMENT_KEY` is not on the list and stays out of the container, since it opens every session in the environment.